Hackathon organizers want a helper agent that can do nearly everything on GitHub for participating teams, apart from removing a repository. Their developer began typing out each permitted tool one by one, and the list kept growing.

Naming the single exception is shorter. In Claude Managed Agents (beta, header `managed-agents-2026-04-01`), the tools of a Model Context Protocol (MCP) server are all enabled by default. The developer omits `default_config` from the `mcp_toolset` and sets `enabled` to `false` on the unwanted tool in `configs`:

```json
{
  "type": "mcp_toolset",
  "mcp_server_name": "github",
  "configs": [{ "name": "delete_repository", "enabled": false }]
}
```

Every other tool on the server remains available. If the organizers later want tools added by the server operator to stay off until reviewed, the opposite pattern fits: `default_config.enabled` set to `false`, with wanted tools enabled explicitly.